Capitalization of "MCP" is what separates C# from Go when you attach an MCP server to a Claude Managed Agents (beta) agent. Go capitalizes all three letters, giving `MCPServers` for the array of servers and `MCPServerName` for the toolset's reference to one of them. C# capitalizes only the first letter: `McpServers` and `McpServerName`. For the tool configuration, the server's name and the toolset-wide permission policy, both SDKs agree on `Tools`, `Name` and `DefaultConfig.PermissionPolicy`.